Elena maintains an open-source library and wrote a small Claude Agent SDK script in TypeScript to summarize open issues. The GitHub server's tool is called `list_issues`, so she put exactly that word in `allowedTools`. Claude still can't call it.

The short name is the problem. The Agent SDK names MCP (Model Context Protocol) tools `mcp__<server-name>__<tool-name>`, with double underscores between the parts. The `<server-name>` part is whatever name the server is registered under, such as its key in `mcpServers`. Elena registered hers under the key `github`, so the full name is `mcp__github__list_issues`:

```typescript
allowedTools: ["mcp__github__list_issues"]
```

These full names belong both in `allowedTools` and in MCP permission rules. If Elena later changes the key in `mcpServers`, the tool's full name changes with it, and she has to update the entry to match.